Twelve new findings land on a pull request that Adaeze, a tech lead, must review. Eleven have fuller explanations and one shows plainer text, and she asks why.

The GitHub Action of the Claude Security plugin for Claude Code runs the ci-review skill. If the scan rendered a report, the skill first marks it complete by writing a file named `CLAUDE-SECURITY-COMPLETE`, holding `complete`, in the report directory. Unless a finding holds CWE-798, CWE-259, CWE-321 or CWE-671, it then dispatches one `claude-security:finding-explainer` agent for each finding that lacks `older_than_the_change`. At most eight go in one message, and the next batch waits until all have replied. Each agent's output path is `<report directory>/explanations/<id>.json`.

The skill retries none and mends no file. Where an explanation is absent, the review shows the scan's own text, which accounts for Adaeze's twelfth finding.